Two people at a farm-equipment rental company are arguing over who should do a job. The company is applying for an Anthropic program and needs Anthropic to recognize its Azure subscription as its own. The app developer says it is a cloud task, and the cloud admin says it is an Anthropic task.

It is both. On Claude Platform this is called linking a cloud account, and it works for an AWS account, a Google Cloud project, or an Azure subscription. The developer works in the Verification Portal at https://portal.anthropic.com, where she identifies the subscription. An admin of the cloud account runs a short setup in the cloud that grants verification access. The outcome is a linked cloud account. The company cannot unlink it on its own; that takes the Anthropic account team or Anthropic support.